Model-specific data retention requirements are conditions that a Claude API configuration has to meet for a request to a given model to go through. When the configuration falls short, the API returns a 400 error. Claude Opus 5.6 and Claude Fable 5.2 require 30-day data retention, though some organizations qualify for zero data retention (ZDR) with them. Organizations that have a ZDR arrangement, or that use a cloud platform, should review the requirements before their first call to either model.